A developer stops re-rendering the system prompt in an agent on Claude Fable 5.2 and wants proof that earlier reasoning now survives. Preserved thinking on the Claude API invalidates thinking after such edits, so the proof is a comparison around this one change: did fewer conversations break, and did the first break move? If an eval is available, its score is added. Changes that alter behavior cannot skip the eval, unless they are safety fixes. The two compared metrics are called break share and first-break turn.